Claude can remain active in a Slack workspace or channel from an earlier pilot even after Claude Tag has been turned off by default. Turning it off by default means disabling **Respond in all channels** on the **General** tab of **Claude's access > Channels > Slack**, but an **Enable Claude Tag** setting held by the workspace or channel itself overrides that page. To remove the override, open the workspace's or channel's page from the **Channels** tab and click the link below its switch, **Use inherited setting**.